**Preflight rules for a Claude Sonnet 5.5 request builder**

A wrapper that assembles Messages API requests for Claude Sonnet 5.5 can catch invalid combinations before they are sent. Two settings interact: effort (`output_config.effort`, how many tokens the model spends) and `thinking`, where adaptive is the default and `{"type": "between_tools"}` makes the model respond without thinking first. Use `between_tools` for that purpose, not `"disabled"`.

**Rule 1: `between_tools` stops at `high`.** It is accepted at `low`, `medium` and `high`. Combined with `xhigh` or `max`, it returns a 400 error, so those levels need adaptive thinking. They should also be chosen only when evals show a quality gain.

```python
def check_sonnet_5_5(request):
    mode = request.get("thinking", {}).get("type")
    effort = request.get("output_config", {}).get("effort")
    if mode == "between_tools" and effort in ("xhigh", "max"):
        raise ValueError("Use adaptive thinking at xhigh or max")
```

**Rule 2: `between_tools` fixes the level for the conversation.** A per-message `output_config.effort` naming a different level gets a 400 error in this mode. A conversation that must vary effort by turn should use adaptive thinking with a per-message `output_config`, which keeps the prompt cache intact and is offered on supported platforms only.

**Rule 3: the output limit covers thinking.** Thinking tokens count against `max_tokens` even when the thinking content is not returned, so leave room for both thinking and reply. The ceiling on Claude Sonnet 5.5 is 128,000. Agentic coding requests should use that value and stream the response. The check above is Python. A Java or PHP port sets this limit through `maxTokens`, and a C# or Go port through `MaxTokens`.